**We're on self-hosted Claude Managed Agents 0.13.0. Do I apply only the changes for 0.14.0 and earlier, or the 0.15.0 ones as well?**

Apply both, because they add up. A deployment on 0.14.0 or earlier makes the changes for leaving 0.15.0, such as the `cma-onprem` to `cma-server` rename, plus a set of its own. That extra set covers the required encryption key, web tools being off by default, individually paused 0.14.0 sessions, `egress.mode` on Kubernetes, and port 8400 on Docker Compose.

At 0.13.0 you avoid one more step. Only releases earlier than 0.13.0 also have to follow the `CHANGELOG.md` in the 0.13.0 archive. You don't need to install the releases in between.